**A plugin connects mid-conversation**

Midway through a session on Opus 5.5, a plugin comes online and the application adds its tools to the next Claude API request. No message changed, yet the replayed `thinking` blocks no longer match. A system prompt that is rendered differently from one request to the next has the same effect. The reason is that preserved thinking, the check on models like Opus 5.5, validates a `signature` that records `tools` and the top-level `system` prompt alongside the messages.